So that an owner can verify the calculations behind a report, the raw pulled data sits on the last tab of the workbook they receive. Ahead of it come a summary tab at the front and one tab for each group of metrics. Claude is told to generate this XLSX file by script instead of assembling it manually. The layout belongs to the report-builder skill in the Small Business plugin from Anthropic.